**Workspace list size on a telemetry destination**

The workspace list of a Claude API telemetry destination holds at most 1,000 workspaces. This list names the workspaces that the destination covers under `include`, or the ones it leaves out under `exclude`. Entries are added one at a time through `POST /v1/organizations/telemetry_destinations/{destination_id}/workspaces/{workspace_id}`, the Add a Telemetry Destination Workspace endpoint. A destination whose `workspaces.type` is `all` has no list at all.